**`permission_policy` on agent tools**

`permission_policy` is the per-tool setting for approving risky actions in Claude Managed Agents (beta). It appears as `permissionPolicy` in Java and PHP and as `PermissionPolicy` in C# and Go. The recommended value on most tools is `auto`. Use `always_ask` instead in either of two cases: you cannot undo the tool's changes outside the sandbox, or relayed end-user text alone should not make the tool run.